Claude telling a user that it doesn't know whether a connector's tool ran can point to a missed deadline. One possibility is that the MCP server needed more than 60 seconds to answer a call, which applies to the first and second call of an upload alike. Another, specific to a Claude chat, is that the two upload calls and their files together took longer than about 200 seconds, a case that can also simply fail the upload. These are time limits on transfers through the experimental `io.modelcontextprotocol/files` extension.